# Change review: moving an MCP server into a Claude Desktop marketplace plugin

**Proposed change:** remove the only entry from Claude Desktop's `managedMcpServers`, ship that server in a marketplace plugin so that it runs on SSH hosts in remote sessions, and set `installationPreference` to `"required"`. The plugin's `.mcp.json` holds an API token, and its `hooks` directory holds another. The deployment is on Amazon Bedrock.

**Comment 1, tokens.** The `.mcp.json` token would land on every device that installs the plugin and on every host where a user starts a remote session. The one under `hooks` can reach the same machines.

**Comment 2, hooks.** Copying plugin hooks to the host is on by default for Amazon Bedrock, given Claude Desktop 7.37095.0 or later and macOS or Linux on device and host. The default also covers Amazon Bedrock Mantle, Claude Platform on AWS, Claude Models on Google Cloud (Anthropic managed), Google Cloud's Agent Platform, Microsoft Foundry, and LLM gateways, including a Claude apps gateway that serves Code sessions no `code` settings, for instance because its policies use `cli`. Copied hooks run unsandboxed as the SSH user.

**Comment 3, empty list.** This is the last managed server. Once it is gone, Code sessions resume loading the MCP servers that users define in Claude Code's own configuration.

**Comment 4, permissions.** The change drops the server's `toolPolicy`, which doesn't move with the server. Add tool permissions for the plugin server.

**Comment 5, enforcement.** `"required"` blocks turning the plugin off in the app only. Users can still disable it in their own Claude Code settings.